On Claude Code versions before v2.1.304, sessions with feature-flag fetching off (telemetry off, a third-party provider, or Claude apps gateway) lack the command that drafts auto mode environment entries, and updating to v2.1.304 or later restores it. It can also be missing in the first session following an install or upgrade, where opening a new session is the step to try. A version under your plan's minimum is another cause; compare the output of `claude --version` and update. In each case the prompt prints `Unknown command: /auto-mode-setup`.